**Need and feature: getting data into a research agent on Claude Platform**

A research agent depends on what it can reach and on how much it can take in. Each need below is paired with the May 2026 release that addressed it.

| Need | Feature | Released |
|---|---|---|
| Cite company filings directly | Web search tool with richer SEC filing data | May 18, 2026 |
| Reach an MCP server in a private network | MCP tunnels (research preview) | May 19, 2026 |
| Change tools during a session | Configuration updates on active Claude Managed Agents sessions | May 19, 2026 |
| Cope with very long tool results | Automatic spill to a sandbox file in Claude Managed Agents | May 19, 2026 |

*Filings.* The improved SEC data helped ground earnings analysis, due-diligence workflows and financial research agents in primary sources, with citations attached.

*Private data.* MCP servers expose tools to an agent. One that lives inside a private network could be connected through MCP tunnels, which was a research preview at release.

*Changes in flight.* Suppose an analyst decides midway that the agent needs a second MCP server. Claude Managed Agents allowed the MCP server and tool configurations tied to an active session to be updated.

*Long results.* The threshold was 100k characters, roughly 25k tokens, and it covered `agent_toolset` and MCP tools. A result of 60k characters stayed below it. One of 400k characters went to a file in the sandbox automatically, and the model received a shortened preview with the file path. The full content remained readable from that file.